The founder of an advisory firm is interested in using AI but has one firm condition: nothing should go to a client or change in the client records without one of her advisors seeing it first. She wants to know whether Claude would act on its own.

Anthropic designed Claude for Financial Advisors, its suite of connectors and workflow skills for advisors, so that the advisor stays in control, with approval required on critical tasks. Claude prepares briefs, summaries and draft analyses for advisor review. Administrative actions such as CRM updates or draft client communications are staged, meaning set up for the advisor's review and approval.

Anthropic also states that investment recommendations, client communications, compliance determinations and other regulated activities remain subject to human review and approval. A recap email Claude drafts for her firm is staged for an advisor to review and approve.